**How to scale up dreaming in Claude Managed Agents (Python SDK)**

Dreams, a research preview feature on the Claude API, take a memory store and 1 to 100 past sessions and return a separate, reorganized memory store. These steps grow a dreaming routine from a trial to regular use.

**Step 1: begin with few sessions.** More sessions and longer sessions raise the cost in roughly linear fashion, so a small first batch keeps the trial inexpensive. Here `client` is the API client, and `store_id`, `session_a` and `session_b` are IDs of existing resources.

```python
dream = client.beta.dreams.create(
    inputs=[
        {"type": "memory_store", "memory_store_id": store_id},
        {"type": "sessions", "session_ids": [session_a, session_b]},
    ],
    model="claude-sonnet-5-6",
)
```

The SDK attaches the right beta header to this call, as it does for session and memory store calls.

**Step 2: poll and watch the tokens.**

```python
import time

while dream.status in ("pending", "running"):
    time.sleep(10)
    dream = client.beta.dreams.retrieve(dream.id)
    print(f"status={dream.status} input_tokens={dream.usage.input_tokens}")
```

The exact totals behind the bill are in the dream's `usage` field, which the C# and Go SDKs call `Usage`.

**Step 3: judge the curation.** After `status` reaches `completed`, review the output store with the Memory Stores API or in the Claude Console. Add more sessions to later dreams once the result is satisfactory.

**Step 4: plan for creation limits.** While dreams remain in research preview, creating them is subject to default rate limits. If the routine needs higher limits, contact support at https://support.claude.com.